The Zoom REST API has two `DELETE` endpoints for cloud recordings, as documented in the recordings reference of the Zoom plugin in Anthropic's knowledge-work-plugins repository.

```bash
DELETE /meetings/{meetingId}/recordings
DELETE /meetings/{meetingId}/recordings/{recordingId}
```

The first deletes a meeting's recordings. The second adds a `{recordingId}` to the path and removes only that single recording file.